**Q: I've got a spare from `prewarm()` in the TypeScript Agent SDK. How do I put it to work, and what can I still configure at that point?**

Call `claim({ prompt, options })` on the `SpareProcess`, which is alpha and needs SDK v0.3.282 or later. The call binds the spare to a session in `options.cwd` and sends its first message. Like `query()`, it returns a `Query` synchronously, so no `await` is needed. You can claim a spare only once.

```typescript
const q = spare.claim({
  prompt: "Summarize this project",
  options: { cwd: "/work/my-project" },
});
```

`options.cwd` is required. The `ClaimOptions` can also set `additionalDirectories`, `model`, `permissionMode`, `maxThinkingTokens`, a flag-settings overlay in `settings`, `appendSystemPrompt`, `title`, `agents`, and per-session tokens in `env`. Claude Code can refuse a claim, so watch the spare's `claimed` promise.